Reviews are due Friday, and Wei, who leads a mobile team, discovers that he can't add the HR add-on a colleague at another company recommended. His company's admin manages plugins for Claude Cowork and hasn't made the Human Resources plugin available yet. He assumes he has to wait.

He doesn't. The plugin and its `/performance-review` skill are an optional starting point, and a plain prompt does the task without them. Wei skips the plugin step, points Cowork at a folder holding his framework, template, last cycle's reviews and roster, and pastes:

```
I'm writing quarterly reviews for my reports. For each engineer in my team list, draft the review in our framework with evidence linked for every claim, drawing on their work this quarter and their last review's growth areas. Flag where I need to add my own judgment; do not write the rating.
```